An online comic-book shop runs a PHP storefront, a Rust image resizer and a Java order system, and its owner likes to check things from a terminal. All four places need the same answer: which code repositories does a given agent session have attached?

Claude Managed Agents (beta) answers with the session resources list, `GET /v1/sessions/{session_id}/resources`, which includes repositories mounted through GitHub access. The spelling varies:

| Where | How it is written |
| --- | --- |
| Java, Rust | `client.beta().sessions().resources().list()` |
| PHP | `$client->beta->sessions->resources->list()` |
| CLI | `ant beta:sessions:resources list` |

Java and Rust put parentheses after every segment, PHP chains with arrows, and the CLI joins the path with colons before the `list` command. Each listed resource has an `id`, used for updates such as rotating a repository's authorization token. Changing which repositories are mounted takes a new session.